**Q: I have about twenty browser tabs open trying to pick a vacation spot, plus a notes file that's a mess. Can the Claude app help with this, or only answer questions one at a time?**

It can take over the whole job. In one conversation, the Claude app can research several travel destinations and build a comparison spreadsheet from what it finds. That replaces work that would typically take hours across multiple tools: searching sites, taking notes and organizing the data. Describe the options you're comparing, for example Lisbon, Reykjavik, Dubrovnik, Kyoto and Oaxaca for a June trip, and ask for a side-by-side spreadsheet. You get back a structured file instead of a pile of tabs and notes.